`AgentToolContext` is the starting point for customizing tools in a Claude Managed Agents self-hosted sandbox. Its arguments are `AgentToolContext(workdir=, client=, session_id=)`, and it is used with `beta_agent_toolset(env)` in Python or `betaAgentToolset(env)` in TypeScript. The tools that result are passed to the lower-level `tool_runner()`. This route lets you add tools or replace them, whereas `EnvironmentWorker`, the SDK's poll, dispatch and execute loop, runs the built-in toolset by default.